# Pull Request Feedback: A Custom HTTP Client Written Only to See Status Codes

**What the author proposed.** A dashboard needs the HTTP status code and headers of each Claude API call made through the Anthropic Java SDK. The author planned to replace the SDK's HTTP client to capture them.

**Reviewer's comment.** The plan describes a real capability. A completely custom HTTP client takes three steps: swap the `anthropic-java` dependency for `anthropic-java-core`, write a class that implements the `HttpClient` interface, and construct `AnthropicClientImpl` or `AnthropicClientAsyncImpl` using the new class. None of that is required for this goal, though. Prefixing any HTTP method call with `withRawResponse()` exposes the headers, the status code, and the raw response body:

```java
import com.anthropic.core.http.Headers;
import com.anthropic.core.http.HttpResponseFor;

AnthropicClient client = AnthropicOkHttpClient.fromEnv();

MessageCreateParams params = MessageCreateParams.builder()
    .maxTokens(1024L)
    .addUserMessage("Hello, Claude")
    .model(Model.CLAUDE_OPUS_5_6)
    .build();

HttpResponseFor<Message> message = client.messages().withRawResponse().create(params);

int statusCode = message.statusCode();
Headers headers = message.headers();
```

**Author's reply.** The rest of the service expects a `Message`. Would the raw response force us to write our own JSON mapping?

**Reviewer's answer.** It would not. The `HttpResponseFor<Message>` object has a `parse()` method that deserializes the response into an instance of the Java class:

```java
Message parsedMessage = message.parse();
```

**Outcome.** The service keeps `anthropic-java` and the default client. The dashboard records `statusCode` and `headers`, and downstream code receives `parsedMessage`.